For advice on rollout, profile layout or read-only versus read/write access when configuring @Claude, the reference file is `best-practices.md`. Custom instructions and GitHub repositories are handled in `github-and-instructions.md`. Presets, OAuth / MCP connections and the way to install one appear in `connections-and-presets.md`. All three files are part of the claude-tag-troubleshoot plugin's `config-guide` skill.